The promotion policy in Anthropic's guide "How to prepare for AI-driven code modernization projects" is the tiered path that sets how deeply humans review each change. Two of its rules follow. First, tier changes by blast radius and agent confidence, using the organization's own change or risk classification if it has one, and keep full human review for critical paths. Second, fix recurring flags at the source: group and analyze flagged changes over time, and when the same kind of flag keeps recurring, fix the cause in the agentic workflow or the certificate (the conditions each change must meet) rather than reviewing each one.